Late on a Friday, a freelance developer named Sofia wants a quick look from her terminal at the batch jobs in her client's Claude API Workspace. She has an API key stored in an environment variable and does not want to write a program for a one-time check.

A single curl command against the List Message Batches endpoint does it. She sends a GET request to `https://api.anthropic.com/v1/messages/batches`, sets the `anthropic-version` header, and passes the key as a bearer token in the `Authorization` header:

```bash
curl https://api.anthropic.com/v1/messages/batches \
    -H 'anthropic-version: 2026-10-21' \
    -H "Authorization: Bearer $ANTHROPIC_API_KEY"
```

With no query parameters, the call returns a page of up to 20 batches, the default `limit`, with the most recently created ones first.